"Prove the eval can be climbed" is the hard prerequisite in `/claude-api hillclimb` that follows confirming a runnable eval. Its job is to rule out, before a single round is spent, that the harness (the machinery that runs and scores the Claude-powered app) is giving misleading results. An eval that executes is not yet one to trust. Climbing on a broken measurement is worse than not climbing at all: the loop "improves" an artifact, victory is declared, and nothing ships.